A person who adds a plugin while using Claude in the browser, or in the Claude Desktop app, will find it available later in Claude Code. The reason is that Claude saves self-added plugins to the user's account, so they travel with the person. A plugin here means a set of files encoding workflows, methodology, and tool connections. One exception applies: organization-distributed plugins do not follow this pattern, as they generally arrive through an admin-managed private marketplace instead.